Suppose you pick a Fable model with `/model` in an interactive Claude Code session, a question about usage credits appears, and you close it without answering. Your model stays what it was. Closing the same question in the middle of a session has a different effect: the turn either ends or carries on with your default model. This question is the Fable usage-credits consent prompt, and its two explicit choices are staying on Fable with usage credits paying for it or moving to the default model.